**Q: Has the Claude for Government desktop client been pentested? How do I get the results?**

A penetration-test summary is available for the Claude for Government desktop client, under NDA (non-disclosure agreement) through Anthropic's trust center. The formal change notification, which FedRAMP requires Anthropic to provide and which contains details associated with the change, is available the same way. In its July 7, 2026 announcement of Claude Code and Claude Cowork in Claude for Government Desktop, Anthropic also said that follow-up penetration-test summaries would be provided once available.